Every time Amara wants Sonnet 4.6, she quits Claude Code, edits her region setting to `europe-west1`, and restarts; for other models she changes it back to `us-east5`. Her company's LLM gateway, a proxy in front of Google Cloud's Agent Platform, serves that one model from a different region than the rest.

Claude Code's per-model region overrides for Agent Platform also apply through a gateway, so the manual swapping is unnecessary. Amara leaves `CLOUD_ML_REGION` at her main region and adds the matching `VERTEX_REGION_CLAUDE_*` variable for the exception:

```bash
export CLOUD_ML_REGION=us-east5
export VERTEX_REGION_CLAUDE_4_6_SONNET=europe-west1
```

Each model that the gateway serves from a region other than `CLOUD_ML_REGION` needs its own variable. Claude Code's environment variables reference lists the exact names. These lines go alongside the base URL, project ID and skip-auth variables of the Agent Platform gateway setup.